`verify-frontend-change` is an example skill, written as a SKILL.md file, from the Claude Code article "Loop engineering: Getting started with loops." It forbids Claude from calling a UI change complete on a successful edit alone, lists four verification steps, and requires a fix and a rerun from step 1 if any step fails.

```
--- 
name: verify-frontend-change 
description: Verify any UI change end-to-end before declaring it done. 
--- 

# Verifying frontend changes 
Never report a UI change as complete based on a successful edit alone. Verify it the way a human reviewer would: 

1. Start the dev server and open the edited page in the browser. 

2. Interact with the change directly. For a new control (button, input, toggle): click it, confirm the expected state change, and screenshot before/after. 

3. Check the browser console: zero new errors or warnings. 

4. Use the Chrome Devtools MCP, run a performance trace and audit Core Web Vitals.

If any step fails, fix the issue and rerun from step 1 — do not hand back partially verified work.
```